The operations lead at a small design studio has an agent keeping notes on brand colours while another session updates notes for the same account. She asks which copy wins when the container's folder and the server disagree.

For the docker-memory demo in anthropics/claude-quickstarts, the answer depends on the file. The Python SDK's `EnvironmentWorker` mounts a memory store, the server-held memory files, as a local directory and reconciles it one file at a time:

- A file changed only in the local directory is uploaded.
- A file changed only on the server is downloaded.
- A file changed in both places is a conflict, and the worker takes the server version and issues a warning.

So if her session edits the colour notes while the other edits a different file, both changes survive. If both edit the colour notes, the version on the server is the one her session ends up with.